**Can a tracker in Claude draw live numbers from a connected app?**

A team forecasting next quarter might hope that its sheet will read deal figures live from an app connected to Claude. Sheets don't have that ability. The figures can be handed to Claude, pasted from Excel or Google Sheets, or imported from a CSV file, Google Sheets, or Excel. The inability to pull live data from connected apps is a current limitation of Claude Sheets, Claude's built-in spreadsheet, available as a beta on Pro, Max, Ultra, Team, and Enterprise plans.